A developer maintaining an internal status dashboard for a bike-sharing service prefers plain shell scripts to SDKs. She wants a curl call that reads her Anthropic organization's details, and her first draft sends only the credential.

Requests to the Admin API made with curl also need an `anthropic-version` header, on every request. An example value is `2026-10-21`:

```bash
curl https://api.anthropic.com/v1/organizations/me \
  -H "x-api-key: $ANTHROPIC_API_KEY" \
  -H "anthropic-version: 2026-10-21"
```

Here `ANTHROPIC_API_KEY` holds an Admin API key (`sk-ant-admin...`), which the API accepts in either `x-api-key` or `authorization: Bearer`. The version she chooses affects what her scripts parse. On `2026-10-21`, several Admin API responses drop older fields with no error; API key responses, for example, carry `scope` in place of `workspace_id`. She adds the header to each curl call in the dashboard's scripts and reads the field names of that version.